The fallback has already run. A chess-training app's export job switched one enormous desktop session to oldest-first reading, collected many pages, and then hit the same "too large to read" 400. The whole job is now stuck on that session.

In the Compliance API on Claude Platform, an oldest-first request to `GET /v1/compliance/apps/sessions/local/{session_id}/messages` that returns `transcript_page_read_limit_exceeded` in `error.details.error_code` should not be retried. The job should do four things instead:

1. Keep the pages of that session that it has already read.
2. Record the session as incomplete.
3. Continue with the rest of the export.
4. Save the `request-id` response header from the failed call, so that the team can give it to its Anthropic representative.

Shrinking `limit` is not a dependable escape from this error, so the developer leaves that idea out of the job.